Testing whether a company keeps covenant compliance and liquidity under stress requires a scenario in which revenue falls, through recession risk or competitive pressure, and margins compress from volume deleverage and pricing pressure. Built around industry cyclicality and the company's vulnerabilities, that stress test also assesses downside protection. It is the Downside Case of datapack-builder, a skill in the anthropics/financial-services investment-banking plugin, which treats it as optional but recommended for LBO analysis.